Paying a freelancer and checking out a project both take place on fiverr.com, even when the freelancer was found during a conversation with Claude. Neither step is carried out inside the integration used for the search. That integration is Fiverr's MCP, whose Claude marketplace listing states that all payments and project checkout happen on fiverr.com.